The maintainer of a wedding-speech drafting app edits its infrastructure by hand on a laptop today and plans to hand routine runs to an automated job next month. She wonders whether one sign-in method should cover both.

The Anthropic Terraform provider for the Claude API has a recommended credential for each case. Before picking either, she checks which scope her resources need. When she types Terraform commands herself at a terminal, she runs `ant auth login`, which creates a login profile and makes it active so that the provider finds it. For the automated job, or any pipeline, she uses Workload Identity Federation: the job presents its own identity token and receives a short-lived access token under a federation rule. The laptop keeps the `ant auth login` profile, and the pipeline gets a federation profile.